**Applying `store.model_request_retention_days` in the right order**

`store.model_request_retention_days` with the value `0` stops a self-hosted Claude Managed Agents server from keeping records of model replies. Apply it in this order:

1. Upgrade every server to the latest release, since an earlier release fails to start with the setting.
2. Set the value to `0`.
3. Restart the servers.

Existing records are permanently deleted from the database, usually within 2 hours of the last restart. Backups retain their copies. The server can no longer find the session behind a reply.